**Q: I'm migrating to Claude's computer toolset and can't find where `enable_zoom` goes. Did zoom disappear?**

Zoom is still there, and it is on from the start. In the computer toolset of the Claude beta Messages API (`BetaComputerToolset20260801`), every member of the tool family is enabled by default, zoom included.

You can't find `enable_zoom` because it is a single-tool option, as is `display_number`, and neither is a field of a toolset entry. The entry carries only `type`, `configs` and `cache_control`. Zoom is controlled through `configs.zoom.enabled`, so turning it off looks like this inside the entry:

```json
"configs": {"zoom": {"enabled": false}}
```

A member disabled via `configs` is removed from the schema that the model is served.